Dmitri volunteers as the technical person for a housing nonprofit. He knows the Slack channel he wants to set up by its friendly name, and he is unsure what Terraform needs in order to find it.

The `anthropic_beta_claude_tag_slack_channel` resource of the Anthropic Terraform provider (public beta) sets up a Slack channel for Claude Tag and locates it by Slack's own identifiers. Its `slack` block requires two strings. `channel_id` is Slack's identifier for the channel and starts with `C` or `G`. `workspace_id` is Slack's identifier for the workspace the channel is in and starts with `T`.

```terraform
slack = {
  channel_id   = "C0456EFGH"
  workspace_id = "T0123ABCD"
}
```

The organization must own the workspace. Dmitri should check both values before applying, because `slack` cannot be updated in place: changing it destroys and re-creates the resource.